`client.beta.agents.create` and `client.beta.sessions.create` are the two Python SDK calls behind a Claude Managed Agents GitHub workflow. The first declares the GitHub MCP server and the tools and carries no authentication. The second attaches the vault that holds the MCP credential and mounts the repository.

```python
import os

agent = client.beta.agents.create(
    name="GitHub Agent",
    model="claude-opus-5-6",
    mcp_servers=[{"type": "url", "name": "github", "url": "https://api.githubcopilot.com/mcp/"}],
    tools=[{"type": "mcp_toolset", "mcp_server_name": "github"}],
)

session = client.beta.sessions.create(
    agent=agent.id,
    environment_id=env_id,
    vault_ids=[vault_id],
    resources=[{
        "type": "github_repository",
        "url": "https://github.com/owner/repo",
        "authorization_token": os.environ["GITHUB_TOKEN"],
    }],
)
```